Finding a code for a supply, device, drug or service in HCPCS Level II (the letter-plus-four-digits code set for items CPT does not cover) takes a search and then a confirmation, both tied to the date of the encounter. That date goes into the `as_of` parameter on the first call, `search_codes`, which also takes the item's name, and the identical date is reused on the second call, `validate_code`. The sequence is what Claude is told to follow by the procedure-coding skill in Anthropic's anthropics/healthcare GitHub repository.